Leila tutors math and has sent students links to Claude chats throughout the year. She tried tracking them in a spreadsheet, fell behind in spring, and no longer knows which conversations are out there.

Claude keeps a log of shared chats for users on the Free, Pro, Max, or Ultra plans, so the spreadsheet isn't needed. On her Pro plan, Leila goes to Settings > Privacy (https://claude.ai/settings/data-privacy-controls), finds the **Privacy settings** section, and clicks "Manage" next to **Shared chats**. A window opens with the title, date shared, and link for each chat that she has shared. From that list she can review her previously shared content, and she can click "Unshare" beside any chat to revoke access to its last snapshot.